Half of the installs at a dental-lab software vendor run on Kubernetes and half under Docker Compose, and one uses a server certificate that the company issued itself. The on-call engineer needs to know how to identify the certificate authority (CA) behind each install of their Claude Enterprise MCP tunnel.

On release 3.0.0 or later, the certificate decides first. An install with your own server certificate uses this command whether it runs on Helm or Docker Compose, from the directory holding the `ca.crt` of the CA that signed its deployed `tls.crt`:

```bash
openssl x509 -in ca.crt -noout -fingerprint -sha256 | cut -d= -f2 | tr -d : | tr A-F a-f
```

That CA might not be your newest one. The remaining installs use the command for their deployment: Helm reads `ca.crt` from the `mcp-tunnel` secret, and Docker Compose reads `data/ca.crt`. Before 3.0.0, ask your Anthropic account team for the fingerprint and revoke no certificate until then.